**Q:** We're building an internal catalog that browses Skills on Claude Platform on AWS, shows each one's history and opens its contents. What's the smallest set of IAM actions?

**A:** Two actions in the `aws-external-anthropic` namespace cover it. `ListSkills` authorizes `GET /v1/skills`, the list itself. `GetSkill` authorizes every read below that:

```text
GET /v1/skills/{id}
GET /v1/skills/{id}/versions
GET /v1/skills/{id}/versions/{version}
GET /v1/skills/{id}/versions/{version}/content
```

The version list belongs to `GetSkill` even though it lists things, and so does a version's content. A browse-only catalog can skip `CreateSkill`, which authorizes `POST /v1/skills`, and `DeleteSkill`, which authorizes `DELETE /v1/skills/{id}`. CloudTrail classifies all of these as Data events, its type for high-volume, data-plane operations.